**Keeping `X-Api-Key` in the Anthropic Python SDK 2.0.0**

*Our proxy belongs to another team and only understands `X-Api-Key`. How do I make Python SDK 2.0.0 send it, even on retries?*

Version 2.0.0 uses Claude API version `2026-10-21` and sends the key as `Authorization: Bearer`. Give the HTTP client an `auth` function that moves the key back:

```python
import httpx2
from anthropic import Anthropic, DefaultHttpxClient


def send_x_api_key(request: httpx2.Request) -> httpx2.Request:
    if request.headers.get("Authorization") == f"Bearer {api_key}":
        del request.headers["Authorization"]
        request.headers["X-Api-Key"] = api_key
    return request


client = Anthropic(api_key=api_key, http_client=DefaultHttpxClient(auth=send_x_api_key))
```

Retries are covered, since the function runs for each request the client sends. For `AsyncAnthropic`, reuse it unchanged with `http_client=DefaultAsyncHttpxClient(auth=send_x_api_key)`.